**Paging through plugin usage in the Claude API**

A script that collects all of an organization's plugin usage keeps requesting pages until the cursor comes back null. That cursor is `next_page`, an opaque string that is passed as `page` on the next request. The rows themselves arrive in `data`, each one a `BetaAnalyticsPluginActivity` object. Setting the `anthropic-version` header is optional, while an API key with the `read:analytics` scope is required. The endpoint behaving this way is the Claude API's beta Get Plugin Usage call, `GET /v1/organizations/analytics/plugins`.